**We invited the wrong address to our claude.ai organization. Can code undo that?**

*New admin here, on Claude Enterprise, and I'm automating onboarding.*

Yes, withdrawing an invite is one of the supported operations. On July 14, 2026, the Admin API opened user management in beta to all Claude Enterprise (claude.ai) organizations. For members and invites, the release covered:

- sending invites and withdrawing them
- listing members
- looking up a member by email address
- changing a member's role
- removing a member

Although the feature was in beta, these member and invite requests took no beta header. The header requirement in that release applied to a different set of calls, the ones for groups and custom roles.